**Which headers does List Skill Versions take?**

*I'm writing a typed wrapper for the Claude API's skill versions listing and marked `anthropic-version` and `anthropic-workspace-id` as required. Correct?*

Both should be optional. The List Skill Versions endpoint, `GET /v1/skills/{skill_id}/versions`, accepts two header parameters, `anthropic-version` and `anthropic-workspace-id`, and each is an optional string. A typical request to `api.anthropic.com` sends the version header next to the credentials and leaves the workspace header out:

```bash
curl https://api.anthropic.com/v1/skills/$SKILL_ID/versions \
    -H 'anthropic-version: 2026-10-21' \
    -H "Authorization: Bearer $ANTHROPIC_API_KEY"
```

The equivalent example request for Claude Platform on AWS does include `anthropic-workspace-id`, so let callers of your wrapper set it.